A web security analyst believes he has spotted a page on one of Anthropic's systems that might let an attacker inject a script. His first thought is to file it with Anthropic's Model Safety Bug Bounty Program, but that Program covers only biological jailbreaks of the Constitutional Classifiers, not flaws in infrastructure. Technical vulnerabilities that potentially exist on Anthropic's information systems go through Anthropic's Responsible Disclosure Policy. The kinds of issues handled that way include misconfigurations, cross-site request forgery (CSRF), privilege escalation attacks, SQL injection, XSS and directory traversal attacks. His suspected XSS issue is on that list, so he should consult the Responsible Disclosure Policy and submit his report under it.